Each MCP tunnel in Claude Enterprise has its own page under **Organization settings > Tunnels** (https://claude.ai/admin-settings/tunnels). The page indicates what the tunnel runs through a few visible signs: whether a **Connect tokens** section is present, whether a **Beta** badge or **Beta token** appears, and which banner is displayed, if any. Those signs select the migration steps for a tunnel that is on an unsupported release or needs a later one. Steps intended for some other starting point can cut the tunnel off.